For two weeks, a backend developer at a logistics company has searched for the one prompt and the one score that would make his shipping-contract digests reliably good. Each new prompt fixes one weakness and exposes another, and no single number tells him whether he is done.

The Claude Cookbook guide "Summarization with Claude" (August 2024) explains why he is stuck. It concludes that building a perfect summarization system, along with the framework that evaluates it, is an art that needs a combination of methods to succeed. On the generation side, he should combine clear prompts, at least 2 examples, guided summarization for domain-specific documents and dedicated strategies for long documents. On the evaluation side, he should mix automated metrics, regular expressions and task-specific criteria. The guide says the most effective approach is often a combination tailored to the particular summarization task.